**How to set up email for self-hosted Claude Managed Agents on Docker Compose**

These steps connect a self-hosted Claude Managed Agents server running under Docker Compose to an SMTP server so that it can send risk detection alerts.

1. Describe the SMTP server in the settings file. If you run the quickstart with its mock sign-in provider, the file to edit is `compose.config.oidc.yaml`. The `mail` block says where and how to send, and `console.url` is the address that the emails link to.

```yaml
mail:
  host: smtp.example.com
  from: cma-server@example.com
  recipients:
    - alerts@example.com
  username: mailer
console:
  url: https://cma.example.com
```

2. Put the password in `.env`, wrapped in single quotes.

```text
CMA_MAIL__PASSWORD='your-password'
```

A single quote inside the password is written as `\'`. Two kinds of password can't be used here: one that ends in a backslash, and one with a backslash immediately before a single quote.

3. Recreate the server container. Open a terminal in which no `ANTHROPIC_`, `CMA_`, `SSL_CERT_` or proxy variables are set, and reuse the `COMPOSE_FILE` value or the `-f` options that started the stack.

```bash
docker compose up -d --force-recreate cma-server
docker compose ps cma-server
```

The second command should show `healthy`. When it shows anything else, read `docker compose logs migrate cma-server`.

4. Send a test email, once for each recipient, with that person's address in place of `user@example.com`. Change `linux_amd64` to `linux_arm64` if the host is Arm.

```bash
docker compose exec cma-server /opt/cma-server/bin/linux_amd64/cma-server check-mail \
  -config /etc/cma-server/config.yaml -to user@example.com
```